**What decides state supplements and flagging strictness**

How strictly Anthropic's Employment Counsel (employment-legal) plugin flags termination risk, restrictive covenant enforceability and leave accommodation depends on a profile value of conservative, middle or aggressive, called the risk posture. State-specific supplement logic, in turn, follows from a record of where employees work: states and countries, single-state versus multi-state status, and planned expansion. That record is the jurisdictional footprint. The plugin's `customize` skill, in anthropics/claude-for-legal, lists both among the settings a user can adjust.